**Q: My plan was to attach the managed identity, test fetching a token, and deal with app registrations later. Does the order matter for Claude API federation?**

It does, and that test would fail. Microsoft Entra ID issues a token only when the requested audience (the recipient the token is meant for) exists in your tenant as an app registration with a service principal. Until the Claude API audience is registered, no token request for it succeeds.

Make the registration your first step in setting up Workload Identity Federation, ahead of the platform identity, the Anthropic configuration and the runtime exchange. It's a one-time job per tenant: a single app registration with its service principal represents the Claude API audience, and every workload in that tenant requests tokens for it.